For a look at a single end customer's standing with Anthropic on Claude Platform, you need an object with `"type": "user_profile"`, an `id` that begins with `uprof_`, and the fields `enforcement_status` and `enforcement_actions`, which describe open restrictions and bans. Those two fields appear on every user profile in a create, retrieve, update or list response, although on Claude Platform on AWS they don't always report actions. The request that retrieves just one profile is `GET /v1/user_profiles/{id}`.